A shift lead reads the morning numbers and wonders two things about the new data link behind them: how old the figures are, and whether something he needs was ever included.

Both questions are covered by what the custom-connector skill in Claude for Manufacturing has Claude record once a connector works. One entry states what the connector cannot do. The skill treats that boundary as just as important as the capability, because a downstream skill, meaning one that reads the connector's data, needs to know what to ask for elsewhere. Another entry states how the connector refreshes: real-time, polled at an interval, or on an export cadence. It also spells out what that timing means for anything time-sensitive that reads the data.